A custom false positive filtering file for the Claude Code Security Reviewer Action (anthropics/claude-code-security-review) should be plain text with three main sections. HARD EXCLUSIONS lists patterns that should be automatically excluded from findings. SIGNAL QUALITY CRITERIA holds questions used to assess whether a finding represents a real vulnerability. PRECEDENTS gives specific guidance for common security patterns in the organization's own environment. The file is passed to the action through the `false-positive-filtering-instructions` input.